Midway through launching a rehearsal-scheduling add-on for Claude, a theatre company's deploy script receives a `503` whose error code is `registration_pending`. The developer has a loop ready that would repeat the call every thirty seconds.

The loop should stay off for this response. In the Plugins API, which serves Claude Enterprise organizations, `registration_pending` from `POST /v1/organizations/plugins` means that the plugin was created but its registration did not complete. The create request must not be sent again.

Recovery goes through the plugin that now exists. The error's `details.plugin_id` names it, and the script uploads the same files as a new version of that plugin:

```
POST /v1/organizations/plugins/{plugin_id}/versions
```

This instruction applies only to `registration_pending`. Any other `5xx` leaves it uncertain whether the plugin was created, and calls for finding out whether the upload was stored.